A Claude workspace held to 1,000 requests per minute in an organization configured for 4,000 shows up in the Rate Limits API's default workspace response as `{"type": "requests_per_minute", "value": 1000, "org_limit": 4000, "source": {"type": "workspace"}}`. The first number is the workspace's stored override, which is why `source` names the workspace. The second is what the organization has set for that same limiter. A report built on these fields must allow for `null` in that position, which occurs if the organization has configured no limit of that type. The field to check is `org_limit`.